Gabriel wants to evaluate a multi-customer agent setup over the weekend, but he has no cloud account and doesn't want to open one for an experiment.

He doesn't need one. The Kubernetes tier of the Claude Cookbook recipe "Hosting your agent", which hosts a Python Claude Agent SDK agent, runs end-to-end on a local kind cluster:

```bash
cd hosting/kubernetes
ANTHROPIC_API_KEY=sk-ant-... ./kind-quickstart.sh
```

The quickstart prints bearer tokens for two demo tenants, alice and bob. Gabriel then sends the same `curl -N POST /sessions/{id}/messages` request used on the Docker and Modal tiers, now aimed at the gateway on port 8080 with an `Authorization: Bearer <token>` header. Sessions are scoped to the tenant that created them, so bob's token gets a 403 on alice's session. Moving to a real cluster later requires registry and ingress changes.